**Q: I've just moved into a data role and keep seeing Interop.io, Julius AI and Snowflake mentioned as companies that use Claude. How do they differ?**

All three sit under Data and analytics in "Powered by Claude", Anthropic's curated directory of businesses that use Claude, but their listings describe different jobs. Interop.io provides an enterprise integration platform and connectivity solutions, enabling data flow and interoperability between different applications and systems. Julius AI calls itself an AI Data Analyst that lets anyone analyze data, get insights and create visualizations. Snowflake covers the end-to-end data lifecycle: ingesting and processing data, analyzing and modeling it, and building and sharing data and AI applications.